**Q: Before we order hardware: was the tunnel client built for fewer architectures than the proxy in Claude Enterprise MCP tunnel 3.0.0?**

**A:** No, the two images covered the same platforms. Release 3.0.0, from December 15, 2026, provided both the proxy image `tunnel-gateway` `v1.0.0` and the tunnel client image `tunnel-client` `v0.4.9` for these two:

```text
linux/amd64
linux/arm64
```

Hardware of either architecture running Linux matches what that release offered. The setup component ran from `tunnel-gateway`, so it came in the same image for both platforms. No other operating system or CPU architecture was listed for 3.0.0, so plan the order around `linux/amd64` or `linux/arm64`.